**Guaranteeing validated tool names and inputs from Claude**

If your code relies on Claude's tool calls having their names and inputs validated against the schema, the Claude Messages API offers a guarantee that you turn on in the tool's definition. It covers the tool name as well as the input. To enable it, add this optional boolean field, called `strict`, to the tool's entry in the `tools` array:

```json
"strict": true
```